**Briefing: The Claude Marketplace for buyers and for partners**

The Claude Marketplace features tools that are powered by Claude and meant for enterprise customers. Two groups take part in it: organizations that buy these tools, and companies that build and offer them.

*The buying side.* An organization with an existing Anthropic commitment can use some of that commitment to purchase solutions through the Claude Marketplace. The solutions come from Anthropic's own customers, that is, companies that have built products on Claude. The arrangement has two stated purposes, which are to simplify procurement and to consolidate AI spend. It covers some of the commitment, not the whole of it.

*The offering side.* Anthropic says it is looking for companies that build Claude-powered products designed for three needs of enterprise customers: security, scale, and compliance. A company that offers its solution on the Marketplace is called a partner.

*How a partner gets started.* A company applies by registering its interest through the partner waitlist. Anthropic's team then follows up to discuss two things with the applicant, its eligibility and the next steps. Eligibility is therefore a subject of the conversation that comes after the application.

*Separate entry points.* The partner waitlist is the route for companies that want to offer a product. Organizations that want to buy through the Marketplace have a different route, labeled "Request to buy."